A tournament scheduler for amateur volleyball leagues gives Claude a fixed token allowance for reasoning on every request, a number the developer tuned by trial and error. Moving to Claude Opus 4.6, he wonders whether to carry that number over.

He should drop it. His setup is manual thinking, `type: "enabled"` with `budget_tokens`, and it was deprecated for Claude Opus 4.6 when the model launched on February 5, 2026. Anthropic recommended adaptive thinking for that model:

```json
{
  "thinking": {"type": "adaptive"}
}
```

To influence how deeply the model thinks about a tricky bracket, he uses the effort parameter, which trades response thoroughness against efficiency. Effort replaced `budget_tokens` as the control for thinking depth on new models. As of February 5, 2026 it supported Claude Opus 4.6 and required no beta header.